**In my TypeScript loop over `query()`, is checking `message.type === "result"` enough before I use the JSON the agent returned?**

No, because a result message can also be an error. With structured outputs in the TypeScript Claude Agent SDK, where you pass a JSON Schema through `outputFormat`, a run that fails validation within the retry limit yields an error result instead of data. The pattern has four checks: the message is a result, its subtype is `"success"`, `is_error` is not set, and `structured_output` is present. Inside your `for await` loop, write:

```typescript
if (message.type === "result" && message.subtype === "success" && !message.is_error && message.structured_output) {
  console.log(message.structured_output);
}
```

When all four pass, `message.structured_output` holds validated data that matches your schema.